Some Claude API keys are scoped to the organization: a personal key or a service account key can have that scope. A C# application that authenticates through the Anthropic C# SDK with such an organization-scoped key also has to say which workspace a request is for. It does so by putting the workspace ID in the `anthropic-workspace-id` request header.